**Is git history a Tool or a Resource in MCP?**

The Model Context Protocol (MCP) specification, version 2026-07-28, lists git history as an example of a Resource, alongside file contents. Resources are structured data or content, provided by an MCP server, that give a language model additional context. They are the application-controlled primitive, which means the client attaches and manages them. Both examples are material that informs the model. Notice the difference from Tools, the model-controlled functions that take actions: file writing is given as an example of a Tool, while file contents are given as an example of a Resource.